**While resuming a saved browsing conversation, I noticed one of Claude's earlier calls has no result in the history. It never ran anyway. Does that matter?**

It does. The Claude API checks the whole conversation when you use the browser use tool (`browser_toolset_20260801`), and each member `tool_use` from an earlier turn needs a matching `tool_result`. An unanswered call causes an `invalid_request_error` before Claude runs, and calls your executor skipped after an earlier failure are no exception. For such a skipped call, add an error result with the call's ID:

```json
{
  "type": "tool_result",
  "tool_use_id": "toolu_01FkP8rTz6uYh2mNq4LsXw7v",
  "toolset_name": "browser",
  "is_error": true,
  "content": "Not executed: an earlier action in this turn failed."
}
```